**We have the Compliance API. For member sign-outs, does its Activity Feed give me anything beyond the audit log, or is it a duplicate?**

It gives a Claude Enterprise organization more. Sign-outs made with the Admin API's beta sign-out request appear in the Activity Feed as `org_user_trusted_devices_revoked`, with counts of the trusted devices and the sessions that the request ended. The feed also includes requests that stopped partway, marked with `completed` set to `false`. The audit log export, which owners download in claude.ai, leaves those partial requests out and holds only sign-outs that finished. Sign-outs appear in the Activity Feed only for organizations that have the Compliance API.